Reordering stock for a chain of bakeries takes two steps: reading levels from an old desktop inventory program, then placing orders on supplier websites. The developer's agent operated the desktop program by screen on Claude Haiku 4.5. After the move to Claude Haiku 5.5, that step errors immediately, and the website step still depends on hand-written scripts.

The failure comes from the tool version. `computer_20250124` returns an error on Claude Haiku 5.5, a breaking change, and its replacement is `computer_toolset_20260801`. If the agent runs on Amazon Bedrock, `computer_20251124` works as well. For the supplier websites, Claude Haiku 5.5 newly supports the browser use tool. Its arrival requires no action from existing code, so the developer can swap the computer tool first to restore the desktop step and consider the browser use tool for ordering afterward.